How much Claude can do in a Claude Code session before it has to stop and ask for approval is decided by the session's permission mode. A developer who opens an interactive session in the terminal or in VS Code, and whose settings don't change the starting mode, begins in the built-in one, which is called auto mode.